**Q: We stream Claude API replies into a chat window. If we use server-side fallback, do we have to give up streaming? I'd also like to label which model wrote the reply.**

You can keep streaming. Server-side fallback on Claude Platform, where the server hands a refused request to another model, can be combined with a streamed response. An application built this way can do three things: display text as it streams in, mark the point at which another model takes over, and find out which model answered. For your chat window, that means you can show a marker at the handover and label the reply with the answering model. Anthropic's example "Streaming a response with server-side fallback" covers this combination.